`max_retries`, set to 10 on the Python SDK client in Anthropic's async tool loop tutorial for the Claude Messages API, controls how many times a failed request is tried again. The 10 retries usually take under a minute in total, and longer if the API says how long to wait. When the last retry fails too, or the error is one that the SDK doesn't retry, the loop ends and the cleanup code stops whatever background tool work is running.

```python
client = anthropic.Anthropic(max_retries=10)
```